**Questions and answers on trust in agent-written modernization changes**

These answers reflect Anthropic's article "How to prepare for AI-driven code modernization projects," published September 23, 2026. Its *certificate* is the set of conditions every change must meet, and its *promotion policy* is the tiered human review path to production.

*Besides tests, what automated checks can a certificate include?*
Depending on the target, it can require that independent adversarial reviews by Claude, each in a fresh context window, find no blocking issues. For user interfaces, Claude-driven computer use should find no regressions. Static analysis and security scans should show no new findings, and compiled targets should have a clean build with passing type checks.

*Which project type is hardest to certify?*
The article names the reimagine modernization, a greenfield rebuild with modified behavior. Its anchor is a behavioral spec, which is less objective than an existing system to diff against. More model judgment is involved, which can make outcomes more variable. Spec-derived tests, adversarial reviews by Claude against the spec, and differential checks on retained behavior carry the certificate, and revisions are expected as the spec is clarified.

*Do humans still review changes?*
Yes. Changes are tiered by blast radius and agent confidence, using the organization's own change or risk classification if it has one, and critical paths keep full human review. When one kind of flag recurs, the cause is fixed in the workflow or certificate instead of reviewing each case.

*Who answers for a bug that reaches production?*
Approvers in regulated environments hesitate over lighter review because a bad change is their risk, while leadership carries the larger risk of an aging system. Anthropic's forward deployed engineers find it best that the policy directive come from the top and be agreed beforehand, so responsibility is shared.